Whether sessions still point at an environment decides how it can be retired in Claude Managed Agents (beta). While any session references it, deletion is not available. Making it read-only is the alternative, and existing sessions continue after that change. Once nothing references the environment, it can be removed outright. The read-only route is called archiving, written in the Anthropic Java SDK as `client.beta().environments().archive(environment.id())`, and removal is `client.beta().environments().delete(environment.id())`.